**Q: I've been analyzing files with Claude for a while in one chat. If I ask for a design now, I assume it uses what we've already done there. Correct?**

Correct. When you ask for a Claude Design design in the middle of a conversation, Claude builds from the files and analysis already in that conversation. It also references your memory, projects, and skills. If the design depends on outside information, connectors and web search work too. Nate Parrott, a product designer at Anthropic, describes this behavior in his July 24, 2026 article, where it is part of his advice to give Claude your real context when you use Claude Design.